"If they say no AI, it's no AI," Ai-jen Poo said about the elected domestic workers she answers to. That authority operates through elected councils for nannies, cleaners and home care workers, and through an AI working group whose monthly meetings with the product team cover content accuracy and design choices. Using the board and council structures that also handle policy work, workers picked the name and logo for, and helped design and vet, the National Domestic Workers Alliance's Claude-based tool Ask Aya.